**I'm new to MCP. How does my app find out which tools an MCP server offers?**

It asks, through the MCP client. In the Model Context Protocol (MCP), the client, which is your application's bridge to MCP servers, sends a `ListToolsRequest` message. That message amounts to the question "what tools do you provide?" The MCP server replies with a `ListToolsResult`, which contains the list of available tools. With an MCP server for GitHub, for instance, the client inside your server sends `ListToolsRequest` to the GitHub MCP server and learns from the `ListToolsResult` what it can call. Both message types are defined in the MCP specification.